`ant beta:worker poll` starts the worker that ships with the `ant` CLI for Claude Managed Agents self-hosted sandboxes. Its toolset is fixed to the built-ins `bash`, `read`, `write`, `edit`, `glob` and `grep`, so custom tools call for the SDK worker (`EnvironmentWorker`) instead. Export the environment key generated in the Console, then point the command at the environment:

```sh
export ANTHROPIC_ENVIRONMENT_KEY=sk-ant-oat01-...
ant beta:worker poll --environment-id env_... --workdir /workspace
```